"The grading seems off in places," reads the feedback on the tests for an essay-comments tool that a tutoring startup built on the Claude API. The author of those tests has 300 cases and no idea where to begin.

A finding from an eval audit becomes usable when it cites evidence. Four kinds of pointer serve: a file, a function, a case ID or a transcript line. A vague remark such as "some labels may be stale" gives the eval's author nothing to act on. The reviewer rewrites the note to name the scoring function and the transcript line where a sound comment was marked wrong. She words it as an observation ("something worth looking at is..."), adds why it might matter and one concrete change, and leaves the decision to the author.